**Which Claude API parameter enables orchestration mode?**

*I searched the request fields for something like an orchestration flag and found nothing. Do I need special access?*

You found nothing because no such parameter exists. An orchestration mode, the session-wide setting where the model fans substantive work out to parallel subagents by default, is something you assemble from three documented parts:

1. An effort level for your requests, such as `xhigh`.
2. A mode reminder, delivered as a mid-conversation system message, that says the mode is active. This part depends on your model and platform supporting such messages.
3. Standing consent in your orchestration tool's description, telling the model to run a workflow for each substantive task without asking while the mode is on.

Anthropic's example combines all three in a single file.